# Worked example: gathering inputs for a blood pressure trial in the clinical-trial-protocol skill

This example follows Step 4 of the clinical-trial-protocol skill from Anthropic's life-sciences repository, using the sample values that appear in the skill's own prompt.

Sections 1-7 of the protocol are finished. The skill instructs Claude to complete the sample size calculation before it generates Section 9, so Claude is to look up the primary endpoint in Section 3 (Objectives and Endpoints) and the study design in Section 4 (Study Design). Suppose the endpoint reads "Mean reduction in systolic blood pressure at 6 months".

The endpoint has to be placed in one of three classes. Binary covers a proportion, success rate or response rate. Time-to-event covers survival or time to progression, which the skill calls possible though not commonly used as a primary endpoint in Phase 2/3. Continuous covers a mean change or score change, and a mean reduction in blood pressure belongs there.

For a continuous endpoint the user answers three items:

1. **Expected effect size**, the mean difference between groups. The prompt offers a suggestion based on similar trials found in the skill's Phase 1, such as "5 mmHg reduction expected", and the user confirms it or supplies another number.
2. **Expected standard deviation**, suggested the same way, for instance "Standard deviation typically 15 mmHg".
3. **Study design**, either superiority (better than control) or non-inferiority (not worse than control).

The prompt closes with optional parameters:

```
Optional parameters (press Enter to use defaults):
- Alpha (Type I error rate): 0.05 (5%)
- Power: 0.80 (80%)
- Expected dropout rate: 0.15 (15%)

Would you like to customize these optional parameters? (Yes/No, default: No)
```

A user who keeps the default answer of No proceeds with those three values, which are the same defaults offered for binary endpoints.